**How much does the Batch API actually save, and does it apply to cached tokens?**

*I already use prompt caching with the Claude API. If I move jobs to batch, is the discount only on the uncached part?*

No, it covers everything. The Batch API on Claude Platform takes 50% off every token of a request, and cached tokens are included in that discount. What you give up is immediacy: results can arrive at any point within 24 hours. So a job that already benefits from caching gets the half-price rate on those tokens too, provided it can tolerate a wait of up to a day.